**The Claude Console check and its gaps**

The Claude Console tests three things when you disable operator-only authentication, the Linked billing default in which your operator service account bills without customer tokens: that your app has `billing:attribution`, `offline_access`, and a default workspace. It checks nothing else. You have to confirm that your store has a refresh token for each linked customer and that requests with their access tokens work. With the mode disabled, losing a customer's refresh token means you can't bill them until they link again. Linked billing is in beta as part of Claude Platform OAuth.